**How to write a clear prompt for current Claude models**

These steps apply to current Claude models, including Claude 4.6 and later models and Claude Haiku 4.5, all of which respond well to clear, explicit instructions.

1. Picture the reader. Treat Claude as a brilliant employee who has just joined and does not yet know your norms or workflows. The more precisely you explain what you want, the better the result.
2. Describe the output. State the format you expect and the constraints it has to meet. Specificity about the desired output can improve what comes back.
3. Ask outright for anything extra. When you want more than the task strictly requires, say so in the prompt. A vague request leaves the model to infer that wish.
4. Sequence the work where sequence counts. If the order of steps matters, or if every step has to be done, write them as a numbered list or as bullet points.
5. Try the prompt on a person. Hand it to a colleague who knows little about the task and ask them to follow it. Anything that would confuse them will confuse Claude as well.

Step 3 is easiest to see in a pair of prompts. This one is less effective:

```text
Create an analytics dashboard
```

This one is more effective, because it requests the additional scope in plain words:

```text
Create an analytics dashboard. Include as many relevant features and interactions as possible. Go beyond the basics to create a fully-featured implementation.
```